A platform that serves Claude Opus 5.6 or Claude Fable models from several AWS Regions on Amazon Bedrock, to end customers who don't use Enterprise Frontier Safeguards (EFS), can't configure retention once for all of them. Every Region in use needs its own run, because the account's retention mode applies Region by Region. Change the Region name each time in this AWS CLI call to `put-account-data-retention`:

```bash
aws bedrock put-account-data-retention --mode aws_review --region us-east-1
```